**`ant apply .` in the webhook-demo directory**

`ant apply .` is the one-time setup command for the Vercel self-hosted sandbox demo in Anthropic's claude-quickstarts repository. It is run from `managed-agents/self-hosted-sandboxes/webhook-demo/`:

```sh
ant apply .
```

The command reads the agent from `agents/webhook-demo.md` and the environment from `environments/webhook-demo.yaml`, shows the plan, and creates both once it is approved. Their IDs are recorded in `claude-lock.json`. The five webhook-started providers share this one directory, so the command is run once whichever of them gets deployed.